A Java backend for an auction house pages the on-call engineer when the cataloguing agent's turn is refused or fails. The alert logic looks at a single value, `stopReason`, and the team is about to switch its sessions over to async tools so that staff can talk to the agent during slow image lookups.

In Claude Managed Agents (beta, header `managed-agents-2026-04-01`), that single check isn't enough for a session with async tools. A client that reads a refusal or a failed turn from `stop_reason` should add two sources. The first is `stop_details` on idle events, named `stopDetails` in Java and PHP and `StopDetails` in C# and Go. The second is `session.error` events on the stream. Idle events alone can't be counted on, because the agent can stop while the scripts that it wrote stay open, and those scripts can keep the session `running`.